**The /start command**

`/start` is the command in Anthropic's productivity plugin that initializes tasks and memory and opens the dashboard. The plugin's README, in the knowledge-work-plugins repository, illustrates it with an example workflow in which Claude creates four items, opens the dashboard in the browser and asks questions to seed memory:

```
You: /start

Claude: [Creates TASKS.md, CLAUDE.md, memory/ directory, and dashboard.html]
        [Opens the dashboard in your browser]
        [Asks about your role, team, and current priorities to seed memory]
```